**Q: How does the Claude Managed Agents cookbook wire an agent up to MongoDB, and what does it build?**

`CMA_with_mongodb_atlas.ipynb` in anthropics/claude-cookbooks shows three paths for connecting MongoDB Atlas: a host-side custom tool, a self-hosted sandbox, and self-hosted MCP. It also presents four retrieval patterns: vector, full-text, RRF hybrid, and `$graphLookup`.

The end-to-end example is a human-in-the-loop fraud-review agent. It records its decisions and an append-only audit trail in the same Atlas cluster, and it pauses on risky cases through the `requires_action` gate. For other settings, the notebook shows an auto-resolving gate for CI and a webhook handoff for production. Running it requires `MONGO_URI` set to an Atlas SRV connection string, and an M0 free cluster works.